The container setup and the standalone crop tool are the two ways to equip Claude Fable 5.1 for complex vision work such as reading dense charts. In the container setup, the model runs as an agent with access to a container that holds the raw images or videos, and this delivers the full benefit of iterative analysis, cropping, and visual verification. The standalone crop tool, which returns a chosen region of an image cropped and enlarged, also helps. It fits cases where running a container is too much overhead.